**How does Claude open, switch between, and close tabs when it's driving my browser?**

Four member tools of the browser use tool (`browser_toolset_20260801`) cover tabs. A member is one of the individual tools bundled in the toolset, and your application executes each call in its own browser.

| Member | Input | What it does |
| --- | --- | --- |
| `new_tab` | none | Opens a tab and makes it the active one |
| `list_tabs` | none | Reports the inventory of tabs |
| `switch_tab` | `tab_id` (required) | Makes that tab active |
| `close_tab` | `tab_id` (required) | Closes that tab |

Since `new_tab` takes no input, it carries no URL; loading a page is the job of the `navigate` member. Most other members treat `tab_id` as optional, but `switch_tab` and `close_tab` always need it.